Support engineers at a translation-management company get one undifferentiated log for each agent session. When the agent starts a large background job over hundreds of help articles, they cannot pick out the entries about that job, and one developer has resorted to searching the agent's prose for phrases like "starting now."

The job is a dynamic workflow run in Claude Managed Agents, in which the agent runs many agents in phases, and events about such runs follow a naming pattern: `workflow_run.*`. Matching on the `workflow_run.` prefix separates them from events such as `agent.tool_use` without parsing any prose.

The primary way to receive agent output in real time is the session's event stream:

```
GET /v1/sessions/{id}/events/stream
```

This server-sent events stream has no replay, so the logging service has to account for dropped connections when it reconnects.